**A `defer_loading` entry appears although MCP tools load upfront**

An LLM gateway can reject a Claude Code request over a `defer_loading` entry even when MCP tools are no longer being deferred. The entry in that case is a placeholder that may remain after you remove the tool used for on-demand discovery, whether by omitting it from `--tools` or by blocking it with a permission rule. The tool in question is `ToolSearch`, and the rule that denies it looks like this:

```json
{ "permissions": { "deny": ["ToolSearch"] } }
```